**Q: I assume Claude Tag is automatically active in channels we share with other companies, now that they're supported. Is that right?**

No, that assumption is mistaken. Letting Claude answer in Slack Connect channels, which are Slack channels shared with another organization, is off by default. According to the Claude changelog entry of October 14, 2026, which introduced the support in beta, an Owner or a Claude Tag admin can turn it on. Until someone in one of those two roles allows it, Claude Tag does not answer in a shared channel. If you need it in one, the person to ask is your Owner or Claude Tag admin.